**New on this team, and the Claude Admin API shows `status.healthy: false` for our customer-owned storage bucket. What's the procedure?**

That value means the bucket failed Anthropic's latest daily check that reached a result. Work through three steps:

1. Contact your Anthropic account team right away. Any Sealed Safety Data that doesn't make it into the bucket might be lost, so this comes first. One report per failure is enough.
2. Repair the bucket, following the documented guidance for a bucket that stops working.
3. Roughly a day after `status.last_checked_at`, fetch it again with `GET /v1/organizations/external_storage/{external_storage_id}` and the `anthropic-beta: efs-2026-10-01` header.

Should the second look still show `false`, go back to the repair step and recheck again.